Confidential clients in Claude Platform OAuth (beta) pick one of two credentials for each `POST` to the pushed authorization request (PAR), token and revocation endpoints. The first is a client assertion, a JWT from your identity provider:

```json
{
  "client_id": "<client ID>",
  "client_assertion_type": "urn:ietf:params:oauth:client-assertion-type:jwt-bearer",
  "client_assertion": "<JWT>"
}
```

The second is `client_secret`, which replaces both `client_assertion_type` and `client_assertion`. Send `client_id` too; an assertion does not make it optional.